Support contacts, when turned on in a Claude Enterprise organization, splits support routing in two. Members of the groups designated in the setting can reach Anthropic's human support. Everyone else in the organization gets AI support, which handles most questions instantly. A separate checkbox, Always include Admins and Owners, can extend human support to all Admins and Owners as well.